A data engineer named Tomás wants his terminal assistant to show words as they are produced. His workaround so far has been to take the finished reply and print it one character at a time with a short sleep, which only fakes the effect and starts late.

The Claude Agent SDK has a real switch for this, partial message streaming. In Python it is a field of `ClaudeAgentOptions`:

```python
options = ClaudeAgentOptions(include_partial_messages=True)
```

The TypeScript SDK spells it in camelCase inside `options`:

```typescript
options: { includePartialMessages: true }
```

Once the option is on, the SDK yields `StreamEvent` messages, which carry raw API events at the moment they arrive. These come on top of what Tomás already gets: the usual `AssistantMessage` and `ResultMessage` objects keep arriving, so his existing handling of complete messages and final results still has its input.